**`--master-user-password` exposure when provisioning RDS for Claude apps gateway**

`--master-user-password` is the `aws rds create-db-instance` argument that sets the database's master password in the Claude apps gateway AWS example:

```bash
--master-username gateway --master-user-password "$PGPASS"
```

For as long as the command is running, that literal argument can be seen in the process table and in audit/EDR logs. If the host is shared or monitored, supply the password through `--cli-input-json` from a file with `0600` permissions instead.